A Java tool for analyzing chess games receives Claude's commentary as a stream, piece by piece as it is produced. On a few runs the output begins, goes quiet, and the connection fails five minutes into the silence.

That matches a built-in limit: in the Anthropic Java SDK, a stream that has started fails after 5 minutes with no data. The limit concerns silence rather than total length. To change it, the developer builds a `Timeout` object with a `read` duration and passes it as the `timeout` of the streaming request:

```java
Timeout.builder().read(Duration.ofMinutes(15)).build()
```

This version tolerates 15 minutes without data. Using `Duration.ZERO` for `read` means no limit at all. A plain duration given as the `timeout`, such as `Duration.ofSeconds(30)`, is a different thing: it caps the whole request and ends a stream that outlasts it.